While planning maintenance windows, an infrastructure manager finds one date in a Claude Desktop banner about old servers and another in the changelog. He can't tell which deadline belongs on the calendar.

For the Claude Desktop notice "Claude may stop connecting to some older servers", the date to plan for is January 4, 2027. It replaces any other date shown in the notice or in the changelog. By then, HTTPS and SSH servers that support only older encryption methods need updating, because commands such as `curl`, `git` and `ssh` that Claude runs in chats and tasks will stop connecting to them. This applies to Claude for Government and Claude Desktop on third-party (3P). Hosts used for SSH remote sessions are a different matter: they have a separate notice with their own requirements and dates, which the changelog covers.